You tell Claude Fable 5.2 in the prompt to skip deliberation and just answer, yet it still thinks before replying. This matches Anthropic's testing, where such an instruction didn't stop thinking at `medium` and above, a range that includes the Claude API default of `high`. The amount of thinking is set by effort, the level that also controls tool calls, turn time, and token use. For basic requests that take too long or cost too much, lowering effort on those turns is the advised step.